Claude's memory has a per-member starting state in Team and Enterprise organizations that depends on the organization's creation date. For organizations created on or after October 31, 2026 (Pacific Time), it starts on for each member, unless that member turned it off before with the same account, and members can turn it off at any time. In older organizations it stays off until the member turns it on. An upgraded organization goes by its first creation date, not the upgrade date. Memory doesn't start on in HIPAA-enabled organizations, organizations on Claude's government platforms, or Claude for Teachers organizations.